A vault in Claude Managed Agents (beta) is an Anthropic-managed credential store, and you decide its scope. Create one per tenant or user, or create a single shared vault, depending on how your application is organized. Credentials inside a vault are keyed by category: MCP credentials by the MCP server URL, and environment-variable credentials by `secret_name`, which is the name of the environment variable.